**Watching a session thread from the command line**

With a session ID, a thread ID and an Anthropic API key in shell variables, a developer can read a Managed Agents thread's server-sent events in a terminal:

```bash
curl https://api.anthropic.com/v1/sessions/$SESSION_ID/threads/$THREAD_ID/stream \
    -H 'anthropic-version: 2026-10-21' \
    -H 'anthropic-beta: managed-agents-2026-04-01' \
    -H "Authorization: Bearer $ANTHROPIC_API_KEY"
```

The version here is `2026-10-21`, and the beta value is `managed-agents-2026-04-01`. This command is a GET call to the Claude API's beta Stream Session Thread Events endpoint.